Two sets of instructions in a travel company's booking agent have summaries that read almost alike: one handles flight changes, the other handles cancellations. Tomás, the engineer responsible, wants to know how each summary should be written.

The skill template in Anthropic's single agent loop kit (`skill/templates/skill-template.md` in anthropics/single-agent-loop-kit) sets the rules for a skill's frontmatter. A skill is a set of instructions that the main agent loads on demand. Its `name` is short and in kebab-case, meaning lowercase words joined by hyphens. Its `description` runs one or two sentences, says what the skill covers and when to load it, and uses the words a user would use. It also "must not sound like any other skill."

Tomás rewrites both. For the first he uses:

```yaml
---
name: flight-changes
description: Moving a booked flight to another date or time. Load when a traveler wants to keep the trip but change when they fly.
---
```